A product designer at a membership nonprofit keeps hearing that users should "have a say," and she wants to know what that looks like on a calendar and an org chart. The National Domestic Workers Alliance (NDWA) offers specifics from Ask Aya, its Claude-based support tool. NDWA runs elected leadership councils for its three main sectors: nannies, cleaners, and home care workers. An AI working group also meets with the product team monthly to weigh in on design decisions and content accuracy. Workers chose Ask Aya's name and logo, and they helped design and vet it through the same board and council structures NDWA uses for policy work. President Ai-jen Poo said her bosses are all elected domestic workers: "If they say no AI, it's no AI."